**`claude mcp` commands for testing a local lazy-auth server**

`claude mcp add`, `claude mcp list` and `claude mcp remove` let an installed and signed-in Claude Code test an MCP server that uses lazy authentication (sign-in deferred until a protected tool is called). Claude Code connects to `localhost` directly, so no tunnel is needed. From the server's project folder:

```bash
claude mcp add --transport http authtest http://localhost:3000/mcp
claude mcp list
```

The list shows `authtest: http://localhost:3000/mcp (HTTP) - ✔ Connected` with no sign-in. When testing is finished, `claude mcp remove authtest` removes the server.